**`content` blocks as citation units**

The `content` array of a Claude API `search_result` block determines how precisely Claude can cite it. A citation covers whole text blocks, identified by `start_block_index` and `end_block_index`, and its `cited_text` contains exactly those blocks' text. Breaking long material into logical blocks therefore yields finer citation boundaries, while a single block means every citation returns the full text.

```json
"content": [
  { "type": "text", "text": "Authentication: All API requests require an API key." },
  { "type": "text", "text": "Rate Limits: The API allows 1000 requests per hour per key." },
  { "type": "text", "text": "Error Handling: The API returns standard HTTP status codes." }
]
```

A citation of the rate limit text has `start_block_index` 1 and `end_block_index` 2.